Late in an on-call shift, Dmitri sees that an agent meant to work on files from S3 has done nothing, though every message he sent was accepted. He needs to find where the failure was recorded.

In a Claude Managed Agents session on Amazon Bedrock that has an `s3_mount` or `s3_object` resource, sending events does not wait for the sandbox, so the request succeeds even if the sandbox fails to start. Problems appear as `session.error` events. They report a failed mount or copy, or a `working_directory` that cannot be created, and they can report other causes too. Dmitri can look for them among the session's events:

```
GET /anthropic/v1/sessions/{session_id}/events
GET /anthropic/v1/sessions/{session_id}/events/stream
```

His alerting should not assume those named failures are the only possibilities, because a `session.error` event may carry a different cause.